**I deleted the Secrets for our MCP tunnel install, but some objects are still hanging around. We're on Argo CD. What's normal?**

After deleting the Secrets of a departing Claude Enterprise MCP tunnel install deployed from the Helm chart, check what remains:

```bash
kubectl -n mcp-tunnel get pods,secrets
```

Nothing from that install should appear, except renewal pods that stay on Argo CD. If a failed setup Job or its pods are still there, remove the Job and its objects:

```bash
kubectl delete job,sa,role,rolebinding,netpol -n mcp-tunnel \
  --field-selector metadata.name=mcp-tunnel-setup
```

When an object persists under Argo CD, remove its `argocd.argoproj.io/hook-finalizer` finalizer, using `kubectl edit` for example. Swap in your install name if it isn't `mcp-tunnel`.